**Preventing Claude from launching a particular subagent in Claude Code**

Claude Code lets you keep Claude from starting chosen subagents through the Agent tool, whether they ship built in or you defined them yourself. List one rule per subagent in the `deny` array under `permissions` in your settings. Each rule is written as `Agent(subagent-name)`, using the value of that subagent's name field. Denying the built-in Explore agent and a custom agent named `my-custom-agent` looks like this:

```json
{"permissions": {"deny": ["Agent(Explore)", "Agent(my-custom-agent)"]}}
```